Scrolling up and down the Data retention page in the Claude Console, the developer of a chess-coaching app finds no place to register the AWS KMS key she made that morning. She starts to suspect the link is wrong.

The section she needs is **Encryption keys**, where Claude Platform lists customer-managed encryption keys (CMEK), the keys an organization keeps in its own cloud account to encrypt Claude data. Its address is https://platform.claude.com/data-controls/retention#encryption-keys. When the section isn't there, select **Organization** from the dropdown menu at the top of the page. From the section, **Add key** starts registration.

Two prerequisites also apply: CMEK must be turned on for the organization, and she must be an Organization Admin. If the Console sidebar shows **Account managed by AWS**, the CMEK setup for Claude Platform on AWS applies instead.